**So does Delight.ai just pick one model and use it for every task?**

It doesn't. Delight.ai, which builds AI customer support agents, chooses a model task by task. Clara Park, a software engineer on Sendbird's AI/ML team, said the team maintains an internal test set built from real examples of the behaviors it cares about: hallucinations, out-of-scope handling, and intent classification edge cases. "Whichever model performs best on a given task is what we use," she said.

The tradeoffs shift with the job. Summary generation needs to be fast, according to Park. Hallucination detection can afford to be slower, but accuracy matters more there.